The rotation procedure for a Claude Compliance API key has four ordered steps that avoid an outage:

1. Create a new key that has the same scopes as the current one.
2. Update the integration to use it.
3. Verify that the integration succeeds with it.
4. Delete the old key.

The steps apply to Compliance Access Keys and Console Admin API keys. With a Console Admin API key, the replacement also gets the scopes for Safety Cases if it is created while the Safety Cases API is available.